# Four DPA terms seen from both sides: a comparison

The dpa-review skill, part of the privacy-legal plugin in Anthropic's claude-for-legal repository, reviews a Data Processing Agreement (DPA) differently depending on the company's role. A processor reading a customer's DPA gets a defensive review. A controller gets a protective review against the controller-side playbook, since the skill holds that vendor DPAs try to give the controller nothing. The playbook is the team's recorded set of negotiating positions.

**Subprocessors.** A processor's worry is a customer veto, which would block new infrastructure until customers approved one by one, and the skill applies the playbook position. A controller's worry is a vendor DPA with no list at all, and the skill requires a published current list plus advance notice per the playbook.

**Audits.** On-site audits on short notice are unworkable at scale for a processor, so the playbook position applies. When a vendor offers no audit rights, the controller's minimum is an independent audit report.

**Breach notification.** A customer's aggressive window often demands notice before the processor knows what happened. Claude is told to research the regulatory floor for each applicable regime, cite primary sources and compare the result with the playbook position. If a vendor sets no timeline, the instruction is to research the applicable floor and require the playbook position.

**Deletion.** Backup and log retention make a very short deletion deadline impossible for a processor, so the skill calls for the playbook position on deletion on termination and a documented backup rotation carveout. Where a vendor makes no deletion commitment, the controller requires its playbook position on deletion plus certification on request.